**Case Study: StudyFetch and the Spark.E Tutor**

StudyFetch is an AI-native learning platform, and Spark.E is its personalized AI tutor. The company appeared as a customer spotlight on May 30, 2024, when Anthropic announced that tool use had become generally available for the whole Claude 3 model family on the Anthropic Messages API, Amazon Bedrock, and Google Cloud's Vertex AI. Tool use enables Claude to interact with external tools and APIs: a developer defines a toolset, a request arrives in natural language, and Claude selects the fitting tool and executes the action when appropriate.

For Spark.E, StudyFetch integrated tools with three jobs. They tracked student progress, navigated course materials and lectures, and created interactive user interfaces.

Ryan Trattner, the company's CTO and Co-Founder, described the result in Anthropic's announcement. "Claude with tool use is accurate and cost-effective, and now powers our live voice-enabled AI tutoring sessions," he said. On the effort required, he reported: "Within just a few days, we integrated tools into our platform." He added that Spark.E "acts agentically—displaying interactive UIs, tracking student progress in context, and navigating through lectures and materials."

Trattner also gave one measurement. Since implementing Claude with tool use, he said, StudyFetch had observed a 42% increase in positive human feedback. That number is StudyFetch's own observation, as reported by its CTO in May 2024.